`BetaBrowserLeftClickToolUseBlock` is one of several browser tool use blocks in the Claude beta Messages API that share a shape. The blocks for `left_click`, `left_click_drag`, `left_mouse_down` and `left_mouse_up` each have `type: "tool_use"`, an `id` string matching `^[a-zA-Z0-9_-]+$`, an `input` specific to the action, a `name` equal to the action's name, and `toolset_name: "browser"`. A `left_mouse_down` block with a sample `id` looks like this:

```json
{
  "type": "tool_use",
  "id": "call_1",
  "input": { "target": { "type": "coordinate", "x": 200, "y": 150 } },
  "name": "left_mouse_down",
  "toolset_name": "browser"
}
```